Two agents simulate power-grid outages for a utility's planning team, one on Claude Mythos 5.1 and one on Claude Mythos 5.2. An engineer wants each to get a second opinion before committing to a long scenario, ideally from one shared model.

The advisor tool (Messages API, beta header `advisor-tool-2026-03-01`) lets an executor model consult an advisor model mid-generation. Fable and Mythos executors at versions 5.1 and 5.2 accept only Fable or Mythos advisors of their own version or a later one. A 5.2 executor takes `claude-mythos-5-2` or `claude-fable-5-2`. A 5.1 executor takes those two plus `claude-mythos-5-1` and `claude-fable-5-1`. A 5.2 model is thus the only kind that serves both agents:

```json
{"type": "advisor_20260301", "name": "advisor", "model": "claude-fable-5-2"}
```

A 5.1 advisor would work for the Mythos 5.1 agent, but the Mythos 5.2 agent's requests would fail with a `400 invalid_request_error`.